Zoom Whiteboard for Claude, a plugin in the Claude marketplace, brings Zoom's whiteboard collaboration into conversations with Claude. It offers three ways of working. It can create a whiteboard from the context of the conversation, it can generate a whiteboard from a Mermaid script, and it can list or retrieve whiteboards that already exist whenever the user asks for them.